**Q: I asked the Claude Enterprise token usage report for a full month and got seven days back. Why? And can I get hourly numbers?**

Seven is the default page size for daily data. On the legacy `GET /v1/organizations/analytics/usage_report` endpoint, `bucket_width` sets the granularity of each time bucket and defaults to `1d`. The `limit` parameter (minimum 1) is the maximum number of buckets per page, and its default and cap depend on the width:

| `bucket_width` | Default `limit` | Max `limit` |
|---|---|---|
| `1d` | 7 | 31 |
| `1h` | 24 | 168 |
| `1m` | 60 | 256 |

Set `limit=31` to fit a month of daily buckets on one page. For hourly numbers, this request returns up to a week per page:

```
GET /v1/organizations/analytics/usage_report?starting_at=2026-03-01T00:00:00Z&bucket_width=1h&limit=168
```